**Rolling back the auto mode update**

The rollback for the auto mode update on Claude Code self-hosted runners works only until February 16, 2027. If sessions break, have them push their work, undo the changes, and restart the runner when it's idle; on-demand runners are replaced by newly started ones instead of restarted. Pushing matters during the rollout too: before restarting the runners that remain after the test runner, have sessions push their work. Self-hosted environments are in public beta on Team and Enterprise plans.